The Trainual plugin for Claude, listed on the Claude marketplace, provides 15 tools for working with a company's training, operations, and performance data. Fourteen of the names begin with `fetch_`, and the remaining tool is `search_content`. Access follows the user's Trainual permissions. The full list of tools is:

```
fetch_curriculum_assignments
fetch_curriculums
fetch_goals
fetch_groups
fetch_meeting_items
fetch_meeting_transcripts
fetch_meetings
fetch_profile_documents
fetch_responsibilities
fetch_scorecards
fetch_softwares
fetch_update_assignments
fetch_update_templates
fetch_users
search_content
```